Proxy and firewall problems are better found by one admin than by a whole engineering organization on launch day. To surface them early, the admin preparing a Claude Code rollout uses at least one machine in the company's environment to sign in to Claude Desktop. Organizations that plan to offer the terminal option add one more step and run the terminal install command there too. The Claude Code communications kit includes this trial run in its list of things to do before sending the announcement.